`JoinParam4WithoutLogin` is the Zoom Windows Meeting SDK struct that holds the details for joining a meeting without logging in. It is reached through `joinParam.param.withoutloginuserJoin` and is used together with `userType` set to `SDK_UT_WITHOUT_LOGIN`. The authentication guide in the Zoom plugin for Claude (`anthropics/knowledge-work-plugins`) fills its `meetingNumber`, `userName` and `psw` fields, where `psw` is the passcode.

```cpp
JoinParam joinParam;
joinParam.userType = SDK_UT_WITHOUT_LOGIN;

JoinParam4WithoutLogin& param = joinParam.param.withoutloginuserJoin;
param.meetingNumber = meetingNumber;
param.userName = userName;
param.psw = passcode;
```